Requests from a travel itinerary builder to Claude Opus 5.6 fail with a 400 error saying data retention must be enabled. The organization has a legacy zero data retention (Legacy ZDR) arrangement and agrees to storage for this workspace.

Claude Opus 5.6 is a Covered Model, requiring 30-day retention unless the organization qualifies otherwise. To enable it in the Claude Console:

1. Open the **Data retention** page (`platform.claude.com/data-controls/retention`) and select the workspace from the dropdown at the top.
2. Select **Standard data retention**. Some organizations, such as those approved for Enterprise Frontier Safeguards, see **Anthropic managed** instead.
3. Click **Save**, then review and accept the terms in the confirmation dialog. Retention turns on only after acceptance.
4. Reload the page and confirm the selection.

Covered Model requests from that workspace then succeed. The setting applies to the workspace's requests to every model.